**Getting a Claude command-line tool onto a new machine**

Setting up a fresh workstation to talk to the Claude API from the shell takes one installation step:

```bash
curl -fsSL https://platform.claude.com/install/ant.sh | sh
```

Anyone who wants to look through the published versions can find them on the releases page of the GitHub repository `anthropics/anthropic-cli`. What the command installs is Anthropic's CLI, invoked as `ant`, which offers commands such as `ant messages create` for sending a message to Claude.